**Beginner question on Claude's browser toolset in TypeScript: what does the click handler look like, and what does Claude see afterward?**

The handler performs the click and returns nothing, and Claude reads "Clicked." as the result. In a subclass of `BetaAbstractBrowserToolset20260801` (beta in the TypeScript and Python SDKs), the member is named `left_click`, and TypeScript keeps that snake_case spelling. Its input gives you `input.target`, the thing to click, and `input.tab_id`, the tab to click in:

```typescript
protected override async left_click(
  ctx: BetaToolsetCallContext,
  input: BetaBrowserLeftClickInput
): Promise<void> {
  await this.backend.click(input.target, input.tab_id);
}
```

`this.backend` is the wrapper you write around a browser automation library such as Playwright. The Python member has the same name, is annotated `-> None`, and calls `self.backend.click(input.target, input.tab_id)`.